`CLAUDE_CODE_NO_FLICKER=1` is an environment variable setting that Claude Code added in version 2.1.89, dated April 1, 2026. It opts the user into flicker-free alt-screen rendering with virtualized scrollback. The rendering was released as opt-in, so it was enabled by setting the variable to `1`:

```
CLAUDE_CODE_NO_FLICKER=1 claude
```